Porting a weather bot from OpenAI to the Claude API, Jonas looks for a role in which to place tool output and finds none.

Model Context Protocol (MCP) proposal SEP-1577 (created 2025-09-30), which added tool calling to MCP sampling, contrasted the two designs. OpenAI has the roles `"system" | "user" | "assistant" | "tool"`, nests `tool_calls` in assistant messages, and returns results like this:

```typescript
{
  role: "tool",
  content: '{"temperature": 20, "condition": "sunny"}',
  tool_call_id: "call_1",
}
```

The Claude API uses only `"user"` and `"assistant"`, and passes tool activity through specially typed content parts. The call is a part of an assistant message:

```json
{"type": "tool_use", "id": "call_1", "name": "get_weather", "input": {"location": "London"}}
```

Jonas returns the output as a `tool_result` part in a user message. This comparison belongs to a Final proposal kept as a historical record.